**Can I see in an audit feed when someone started setting up directory sync for our Claude organization, or when it got torn down?**

Yes. The Claude Compliance API lists compliance activities through `GET /v1/compliance/activities`, and two activity types cover those moments. `org_directory_sync_add_initiated` (object `OrgDirectorySyncAddInitiated`) is recorded when setup of organization directory sync was initiated. `org_directory_sync_deleted` (object `OrgDirectorySyncDeleted`) is recorded when the directory sync was deleted. To fetch only these two, pass them in the `activity_types[]` query parameter:

```
GET /v1/compliance/activities?activity_types[]=org_directory_sync_add_initiated&activity_types[]=org_directory_sync_deleted
```

Each record includes an `actor` field. Activation is a separate event, `org_directory_sync_activated`, so the "add initiated" record marks only the start of setup.